Backpackers type prices into a travel budgeting app, which must convert them with real exchange rates instead of estimates. The app runs on Claude Fable 5.2, a model that returns a 400 for `tool_choice` types `any` and `tool`, so the call cannot be compelled.

Three steps replace compulsion on the Claude API. Send `tool_choice` as `{"type": "auto"}`. Name the tool in the prompt: "Use the convert_currency tool to answer." Check that a call was made and retry if not, because `auto` promises none.

Adding `strict: true` to the tool protects the arguments:

```json
{
  "name": "convert_currency",
  "description": "Call this when the user gives a price in a foreign currency",
  "strict": true,
  "input_schema": {
    "type": "object",
    "properties": {
      "price": {"type": "string", "description": "Amount and currency, e.g., 40 EUR"}
    },
    "required": ["price"]
  }
}
```

They stay schema-valid when `stop_reason` is `tool_use`.